**`.mcp.json` servers in `claude -p` and SDK sessions**

Servers in a project's `.mcp.json` connect without a prompt when Claude Code runs through `claude -p` or the SDK in a folder you never trusted. Whether a server was approved makes no difference. The SDK adds one condition: it loads these servers only when `settingSources` includes project settings. Running `claude mcp list` in the same folder still reports such a server as pending, even though the session connects it.